The founder of a small consultancy dislikes reports that flag problems and leave her to work out the answer. Her pitch deck and her email templates describe the firm differently, and she wants a proposed fix to accept or reject.

Tribe AI's Brand Voice plugin for Claude Cowork handles such ambiguities as open questions in its guideline template. Every entry under "Open Questions for Team Discussion" follows this shape:

```markdown
1. **[Question Title]**
   - What was found: [description of ambiguity]
   - Agent recommendation: [suggested resolution]
   - Need from you: [specific decision]
```

The first line describes the ambiguity, the second gives the agent's suggested resolution, and the third names the specific decision needed from the team. The middle line is mandatory. The template's usage notes say: "Every open question must include an agent recommendation".